Morning Consult's plugin, according to its listing in the Claude Marketplace, gives direct, on-demand answers, so users do not wait for manual data pulls. The listing names three kinds of work that users can do with it: analyze trends, compare markets and consumer groups, and layer Morning Consult insights with internal data that is available in their AI environment.